**Q: Which request fields need rewriting for Claude Sonnet 5.6 if I'm on a 4.x model?**

From Claude Sonnet 4.6, Claude Sonnet 4.5, Claude Sonnet 4, or Claude Haiku 4.5, three Messages API request changes are common to all four:

* Thinking budgets give way to an effort level, set with `output_config.effort` (`outputConfig.effort` in Java and PHP, `OutputConfig.Effort` in C# and Go).
* Forced tool use becomes `auto` plus strict tools.
* Sampling parameters such as `temperature` come out.

A fourth shared step concerns saved history: replay stored conversations through the account that produced them. Each of these models has further steps as well. For example, replacing assistant prefills applies to Claude Sonnet 4.5, Claude Sonnet 4, and Claude Haiku 4.5.